Fixing a bug might call for a repository, an uploaded log file and notes remembered from earlier sessions. All three get to an agent in the Claude Managed Agents beta through one concept. You upload the file and attach the repository as resources. The notes live in a memory store, the persistent cross-session memory feature, and that store joins the session as a resource too, using the type `memory_store`.